Committee members need not be named when a protocol describes its leadership bodies, such as a Steering Committee, Executive Committee or Subcommittee; a short account of each committee and its role is enough. Administrative requirements or functions specific to a country are described too when they materially affect how the study is run, while the list of team roles and responsibilities for conducting, managing or overseeing the trial belongs in the MOP. These instructions come from Section 10.1.5 of FDA-Clinical-Protocol-Template.md in Anthropic's clinical-trial-protocol skill.